A recruiting-software company checks its clients' Enterprise Frontier Safeguards (EFS) approval once a day and would like to hear sooner when something might have changed. A developer considers polling every few minutes.

An organization webhook fits better. It delivers an event when a customer's status might have changed. In the Claude Console, she subscribes an organization webhook endpoint to **Program status updated**. With the API, she lists `user_profile.program_status_updated` in `enabled_events`. The field is `enabledEvents` in Java and PHP and `EnabledEvents` in C# and Go.

Organization webhooks are available only on Claude Platform. An organization approved to offer EFS usually doesn't need to request access to them, so she can generally go straight to registering the endpoint. The daily check stays, because the events don't report every change.